**Briefing: the DevExpress Blazor Components plugin**

DevExpress Blazor Components is a plugin in the Claude marketplace that packages a set of DevExpress Blazor skills. Its listing summarizes the coverage as ten areas: AI Chat, charts, gauges, Grid, Treelist, Pivot Table, Scheduler, Combo Box, Ribbon and Toolbar. The marketplace files it under two categories, Engineering and Code.

**Developer tier.** The plugin carries the Verified tier. In the Claude marketplace, Verified plugins come from developers whose identity Anthropic has verified.

**How the skills are described.** Each skill listed with the plugin has a name that begins with `devexpress-blazor-`, followed by the component area it handles, and a description of what it generates or builds and when to use it. The first two areas in the summary show the pattern.

- `devexpress-blazor-ai-chat` generates and configures DevExpress Blazor AI Chat, whose component name is DxAIChat. The listing describes DxAIChat as an AI-powered chat UI for Blazor apps. The skill is meant for building conversational assistants and for integrating providers, among them OpenAI, Azure OpenAI and Ollama.
- `devexpress-blazor-charts` generates and configures DevExpress Blazor Charts, a family that takes in DxChart, DxPieChart and DxPolarChart. It handles common chart types: line, bar, area, pie, donut, scatter, bubble and financial. Its scope extends past the choice of chart type to data binding, axes, series and labels.

A developer who wants a chat assistant in one part of a Blazor app and a line chart in another would find a skill for each of those jobs in this single plugin.